**Repository README: local configuration for our Claude Platform on AWS service**

This service calls Claude Platform on AWS, the Claude API operated by Anthropic and accessed through an AWS account. It authenticates with AWS Signature Version 4 (SigV4) request signing.

*Point the SDK at the workspace.* The SDK clients read these two variables automatically. Substitute the team's workspace ID and that workspace's AWS region, since a workspace is bound to a single region.

```bash
export ANTHROPIC_AWS_WORKSPACE_ID='wrkspc_01AbCdEf23GhIj'
export AWS_REGION='us-west-2'
```

A third variable, `ANTHROPIC_AWS_API_KEY`, holds a key for API key authentication in place of SigV4. This service doesn't use it.

*Supply AWS credentials.* Pick a method that the SDK supports. On a laptop, the relevant entries of the AWS default credential provider chain are:

| Where credentials live | Details |
| --- | --- |
| Environment variables | `AWS_ACCESS_KEY_ID`, `AWS_SECRET_ACCESS_KEY`, `AWS_SESSION_TOKEN` |
| Shared credentials file | `~/.aws/credentials` |
| Shared config file | `~/.aws/config`, including SSO and `credential_process` |

*Get permission to call the API.* The IAM principal behind those credentials needs three actions:

- `aws-external-anthropic:CreateInference` on the workspace
- `sts:GetWebIdentityToken`
- `sts:TagGetWebIdentityToken`

*If a call returns 403.* A `permission_error` that mentions `sts:GetWebIdentityToken` or `sts:TagGetWebIdentityToken` also names an IAM principal. Ask an administrator to grant both STS actions to that principal, even when the message lists only one of them.